`block.codeExecutionToolResult()` is the second accessor to check when searching a non-beta Claude API response for generated files in the Anthropic Java SDK. The first is `block.bashCodeExecutionToolResult()`. Calling its result `r`, the path continues through `r.content().bashCodeExecutionResultBlock()` and then `.content()`, where every entry offers `.fileId()`.

```java
// 1. block.bashCodeExecutionToolResult()          -> r
// 2. r.content().bashCodeExecutionResultBlock()
// 3. .content(), each entry with .fileId()
// Also check: block.codeExecutionToolResult()
```